After interviewing the user about a new skill, Claude has to record an identifier, a statement of what the skill does and when it triggers, any required tools or dependencies, and then everything else the skill contains. The first three go in `name`, `description` and `compatibility` respectively, with `compatibility` being optional and rarely needed. Together with the rest of the skill, they make up the SKILL.md components listed by the `skill-creator` skill in Anthropic's anthropics/claude-plugins-official repository.